**Q: We have metrics and a pager wired up, but our log store has no read-only access yet. I assume that blocks installing the On-Call Kit?**

It doesn't. The first install step for Anthropic's On-Call Kit is to check that a read-only connection exists for each capability you plan to bind: metrics (Grafana, Datadog and the like), logs, code host, pager, and your alert channels. A missing one is acceptable. The kit works around each gap, and the Gaps section of `STACK.md`, the generated file mapping capabilities to connectors, records exactly what you lose without it. What matters is timing: do the check before you ask anyone for anything, so you know what is missing going into the conversation with your admin instead of discovering it afterward.